**Our chat prompt has the two "treat that answer as done" sentences from the Claude Opus 5.5 prompting guide. What do they do to Claude Fable 5.2?**

Those sentences, offered for chat system prompts, instruct the model to regard an earlier answer as finished and to direct its thinking at the newest message. Anthropic tested them on Claude Fable 5.2 at `high` effort and saw two effects.

First, the model thought less on follow-up questions. Second, it became far less likely to flag mistakes in answers it had already given. The second effect is the one to weigh for a chat product: if users benefit from Claude Fable 5.2 continuing to re-examine its earlier replies, the sentences should be left out.